An hour after submitting her first plugin to the Claude directory, a freelance developer hears that GitHub is having trouble. She worries that the automated check of her code broke partway through and considers starting the submission over.

Her plugin's page in the Claude directory developer portal, at claude.ai/directory/manage, shows the status **Scanning**. For a plugin bundle, this means the submission went through and the security scan is either waiting to start or running. Anthropic acts next, and there is nothing to do on her side.

The GitHub trouble doesn't change that. If a scan attempt fails on Anthropic's side or on GitHub's side, the directory retries it, so she can leave the submission alone and check the status again later.